Two checks are useful before adopting file editing with Claude: release status on the chosen platform and eligibility for zero data retention (ZDR). On status, the answer is stable for Microsoft Foundry, both the Google-managed and Anthropic-managed Claude Models on Google Cloud, Claude Platform on AWS, Amazon Bedrock and its bedrock-runtime variant, and the Claude API. On ZDR, the answer is eligible, subject to restrictions on Covered Models. Both answers describe the client-side text editor tool.